# Before the drafting starts: a sequence from the aia-generation skill

In Anthropic's claude-for-legal repository, the `ai-governance-legal` plugin's `aia-generation` skill produces AI impact assessments. Step 1 (risk track) comes first and Step 2 (intake) follows. Both precede the written assessment, whose treatment of uncertain dates depends on the user's role.

**Step 1, research.** Risk tiers and triggers for each regime are looked up in the configured tool: Westlaw, EUR-Lex, regulator sites or a firm platform. Should a query yield few or no results, the "no silent supplement" rule has Claude report the findings and halt, without turning to web search or model knowledge unless it asks first.

**Step 1, fast or full.** The file `~/.claude/plugins/config/claude-for-legal/ai-governance-legal/CLAUDE.md` sets the criteria for abbreviated, fast-track treatment. Absent such criteria, the assessment is full, and the user is asked what to record for next time. Doubtful cases also go full, because the skill judges a mistaken fast track worse than extra thoroughness on a low-risk system.

**Step 2, the system.** Intake is conversational and finishes before writing begins. It seeks a plain description of the AI's function, the model or vendor behind it, whether it is off-the-shelf or fine-tuned, and whether it emits text, a score, a classification, a recommendation or an action.

**Step 2, the data.** Questions cover what goes in, whether and whose personal data is included, whether company data trained the model or it is a foundation model lacking company-specific training, and whether inputs leave the perimeter for a third-party model API.

**In the written assessment.** If `## Who's using this` gives the role as Non-lawyer, uncertain dates, deadlines, phase-ins and thresholds become phrases like "effective date: confirm with counsel". Lawyers see inline `[verify]` tags, which mark items to check.